**Why did I get a plain refusal with no fallback on the second request of a turn? Server-side fallback is definitely configured.**

If that second request was resuming a paused turn, this is how it works. With server-side fallback and Resumable Messages enabled together on the Claude API (beta, header `resumption-2026-10-08`), a resuming request doesn't fall back, even though `model` and `fallbacks` are unchanged. When Claude refuses the resume, start the turn again.

The reason for the pause affects your options. A turn that paused at `pause_turn` might be eligible for a retry on another model instead; check `stop_details.resumption` for the type `available_on_other_model` and a token. After a pause at `max_tokens` or the server timeout, the refusal never has a token.